A freelance copywriter has ten minutes before a kickoff call and wants a quick feel for how her new client sounds. If the client's guidelines were generated with the Brand Voice plugin, which Tribe AI built for Claude Cowork, the part to read is the Executive Summary, placed right after the generation metadata. The plugin's guideline template sets it at 2-3 paragraphs that give an overview of the brand voice. It addresses three questions: "What makes this brand distinctive?", "What is the core personality?" and "How should content feel to the reader?" Those paragraphs give her the overall picture in prose, while the tables that follow, such as the tone matrix and the terminology guide, hold the detail she can study after the call.